The built-in Explore subagent in Claude Code does not always run on the parent conversation's model. When the parent conversation runs Fable, Explore runs on Opus if you use a Claude subscription, an Anthropic Console account, or an LLM gateway reached through `ANTHROPIC_BASE_URL`. On other providers, Claude Platform on AWS among them, Explore runs on Fable.